**Q: I spotted `claude_survey_responses_exported` in our activity log. What did the admin actually download? I figured it was just summary totals.**

It was individual responses. In the Compliance API feed (`GET /v1/compliance/activities`), `claude_survey_responses_exported` records an organization admin downloading an in-app survey's responses as a CSV file with one row per response.

Each row holds the member's email address; the groups, department and cost center they were invited through; the product they answered in; the submission time; and their answers. The email address is blank if it is no longer available, for example because the member left the organization.